Both figures computed from Compliance API Security posture results, the passes and the total, can come out lower than those on the Security posture page. One reason is that certain controls counted by the page are missing from the response, unnamed. Treating a missing control as Passed is wrong. A control that once appeared and has since vanished can be detected, while one that never appeared cannot, and the detection works by comparing `id` values across the organization's responses.